**Matching rules for `allowed_hosts`**

`allowed_hosts`, at `items.auth.environment_variable.networking.limited.allowed_hosts` in the `anthropic_beta_vault_credentials` data source of the public beta Anthropic Terraform provider, lists the destination hosts of outbound requests that a vault credential's secret is substituted into. An entry matches the request host exactly. A wildcard entry such as `*.example.com` matches any subdomain of `example.com`, but it does not match `example.com` itself.

```text
*.example.com   matches any subdomain of example.com
*.example.com   does not match example.com
```